An operations manager, Leila, keeps an onboarding guide for new hires who use Claude Code. Her guide tells people to type `/extra-usage`, but a newcomer reports that the CLI talks about "usage credits" and asks whether the guide points to something that was removed.

Only the name changed. Claude Code 2.1.144, released May 19, 2026, renamed "extra usage" to "usage credits" throughout the CLI's text, and the command `/extra-usage` became `/usage-credits`. That release kept the old command name working, so people following Leila's guide were not left with a dead command.

The practical fix is to edit the guide so that its wording matches what newcomers see on screen: replace "extra usage" with "usage credits" and list the command as:

```
/usage-credits
```